During a vendor review, an in-house lawyer raises a plain question: if conversations are being checked for abuse, does a person at the vendor read them? For Anthropic's Enterprise Frontier Safeguards (EFS), the answer is a guarantee called no operator human review. Neither Anthropic personnel nor cloud provider personnel access a customer's inputs and outputs. Among the operators, only automated safety monitoring, the system that looks for patterns of misuse across many requests, can access this data. When that system finds a risk, it creates a Safety Case for the customer to review, and the case does not include inputs and outputs. The data itself sits in storage the customer brings, under access policies the customer configures.